A platform engineer at a game studio copied an example configuration covering three providers, but his company uses only Anthropic and Amazon Bedrock. Now the Claude apps gateway refuses to start.

The cause is a leftover `foundry` line in the `models` block of `gateway.yaml`. Each entry there has an `id`, can have a `label` and an optional `description` (shown in clients that surface it), and holds an `upstream_model` map:

```yaml
models:
  - id: claude-opus-4-8
    label: Claude Opus 4.8
    upstream_model:
      anthropic: claude-opus-4-8
      bedrock: us.anthropic.claude-opus-4-8   # or an inference-profile ARN
      foundry: your-opus-deployment-name
```

Every key under `upstream_model` has to equal the `name` of a configured upstream, and that name defaults to the provider name. A key with no matching upstream fails boot. He deletes the `foundry` line and keeps only the providers he actually configured.